**Does `MessageBatch` still apply once I'm on the beta batches path?**

*I've used `MessageBatch` and `MessageBatchIndividualResponse` for ages with the Claude Java SDK and assumed the beta client hands back the same types.*

No. With `client.beta().messages().batches()`, the path for Message Batches that need a beta feature, the result classes gain a `Beta` prefix. `BetaMessageBatch` takes the place of `MessageBatch` for the batch itself, and `BetaMessageBatchIndividualResponse` takes the place of `MessageBatchIndividualResponse` for each request's result.

```java
BetaMessageBatch batch = client.beta().messages().batches().create(params);
```

The rule differs for inputs: `params` here is still a `BatchCreateParams`, unprefixed, but imported from `com.anthropic.models.beta.messages.batches`. The unprefixed result types belong to `client.messages().batches()`.